On a pitch deck slide, a column of words sits left-aligned, header included, while a column of numbers is either right-aligned or centered, with its header aligned the same way as its figures. The table itself has to be a real PowerPoint table object and should stretch across the designated section width completely. Claude follows these rules under the pitch-deck skill that Anthropic includes in the Pitch Agent plugin of its financial-services repository.